Code that rebuilds a conversation history for the next turn often edits or trims what the model returned earlier. For a multi-turn conversation continuing on Claude Fable 5, or continuing on Claude Mythos 5, the guidance at the June 9, 2026 launch ruled that out for one part of the response. As long as the model stayed the same, that part had to go back exactly as received: the thinking blocks.